**Reading `main.log` for plugin marketplace problems in Claude Desktop on 3P**

A plugin marketplace is a `marketplace.json` catalog that an organization hosts in a git repository or over HTTPS. It can load in Claude Desktop on 3P and still fail to deliver a plugin. Four messages in `main.log` explain such cases, and they fall into two groups.

The first group concerns git marketplaces that are unpinned, meaning that the entry isn't fixed to a particular commit. Claude Desktop stops all automatic installation and updating from such a marketplace when it logs one of three messages. "its address leads to a public host" applies to an entry without a credential whose server redirects git to a public host. An unpinned, credential-free entry gets no automatic installs or updates when its server gives no answer, either. "anyone can read its repository" describes a mismatch in which the entry carries a credential although the repository is public. "couldn't check its repository" appears when the host didn't answer clearly whether the repository is private. Under these last two messages, nothing is taken away from users: their installed plugins remain, and installing or updating a plugin by hand still works.

The second group has one message, and its symptom differs. With `archive has no sha256`, the plugin is absent from the **Plugins** page. The remedy is an edit to the catalog: add the digest of the plugin's archive to `marketplace.json`.